How finely can no-retention handling be targeted? An infrastructure engineer at a lab-notebook software company needs to know before choosing where to run Claude, because only some of the company's customers will get it.

For zero data retention (ZDR) offered to end customers, the unit of coverage depends on the platform:

| Platform | Scope of ZDR |
| --- | --- |
| Claude Platform | A workspace |
| Claude Platform on AWS | A workspace |
| Claude Models on Google Cloud (Anthropic managed) | A workspace |
| Amazon Bedrock | A whole AWS account |
| Claude Models on Google Cloud (Google managed) | Can cover a whole project |
| Microsoft Foundry | Can cover a whole subscription |

Eligible and ineligible customers' requests must be separated. On the first three platforms, a workspace for each group does that. On Amazon Bedrock, traffic that isn't eligible belongs in an AWS account without ZDR.